**Q: Half the people we pay are contractors. My understanding is that the Gusto plugin for Claude only handles employees, so it wouldn't help us there. Correct?**

That's mistaken. The Gusto plugin's listing in the Claude marketplace shows six contractor tools, which form three pairs of a `list_` tool and a `get_` tool. For the contractors themselves there are `list_contractors` and `get_contractor`. For their payments there are `list_contractor_payments` and `get_contractor_payment`. For payment groups there are `list_contractor_payment_groups` and `get_contractor_payment_group`. These appear alongside employee tools such as `list_employees` in the same plugin, which connects Claude to your Gusto account.